**Why a run's label looks cut off**

A client that displays the progress of a Claude Managed Agents workflow run (beta), the execution of an agent-written program that runs many agents, may see text that stops short. The server trims overly long labels on both runs and their phases. Two lengths apply, 64 characters and 256 characters. The 64-character length belongs to the `name` field, and the 256-character length belongs to the `description` field.